**Skipping the export-and-upload step with ledger data**

Finance staff who want Claude to read ledger figures without exporting files and uploading them can link the tool itself. The feature that does this is called a connector. Two points matter during setup. The first is order: the ledger comes first, followed by wherever the team keeps its workbooks and templates. The second is permissions: because Claude works through the account of the person using it, it has exactly the access that person has in each connected tool.